**`{"role": "system"}` entries go after the user turn**

`{"role": "system", "content": ...}` entries inside `messages` are mid-conversation system messages, and Anthropic's Python orchestration mode example (Claude API, `claude-opus-5-6`) uses them to switch multiagent fan-out on and off. Order matters: the user's message is appended first, and whichever system notices are due come right behind it. That sequence meets the placement rule that a system message follows a user turn, and it leaves all cached bytes earlier in the conversation unmodified. Check that your model and platform support mid-conversation system messages before relying on them.

```python
self.messages.append({"role": "user", "content": user_input})
self.messages.extend(self._due_system_messages())
```